`enforced_spend_limit_reached` is the value of `error.details.error_code` on the Claude Messages API when an HTTP 429 results from reaching the usage tier's monthly spend cap. Checking it separates that response from an ordinary rate limit. The accompanying message opens with "You have reached your API usage limits" and gives the date and time when access comes back.

```json
{
  "type": "error",
  "error": {
    "type": "rate_limit_error",
    "message": "You have reached your API usage limits: your organization has crossed its monthly API usage threshold, set based on your organization's API tier. You will regain access on 2026-09-01 at 00:00 UTC.",
    "details": { "error_code": "enforced_spend_limit_reached" }
  },
  "request_id": "req_018EeWyXxfu5pfWkrYcMdjWG"
}
```